**Code review: an HTTP client for Claude Managed Agents vaults**

A pull request adds a route table for the vault API of Claude Managed Agents (beta). A vault is Anthropic-managed storage for credentials, and a credential is a single secret in it. The submitted routes were:

```
update vault        PATCH  /v1/vaults/{vault_id}
update credential   PUT    /v1/vaults/{vault_id}/credentials/{credential_id}
archive vault       DELETE /v1/vaults/{vault_id}
archive credential  DELETE /v1/vaults/{vault_id}/credentials/{credential_id}
```

**Comment 1: wrong methods on the updates.** The paths are right, but neither `PATCH` nor `PUT` is the method here. UpdateVault and UpdateCredential both use `POST` on the resource's own path.

**Comment 2: the vault archive route deletes.** `DELETE /v1/vaults/{vault_id}` is DeleteVault. Archiving is a different operation, ArchiveVault, sent as a `POST` to the `/archive` subpath. As written, a caller who asks to archive would delete the vault.

**Comment 3: the same mix-up for credentials.** DeleteCredential and ArchiveCredential are also two operations, and the submitted route is the delete one.

The corrected table keeps delete and archive as separate entries:

```
UpdateVault        POST   /v1/vaults/{vault_id}
DeleteVault        DELETE /v1/vaults/{vault_id}
ArchiveVault       POST   /v1/vaults/{vault_id}/archive
UpdateCredential   POST   /v1/vaults/{vault_id}/credentials/{credential_id}
DeleteCredential   DELETE /v1/vaults/{vault_id}/credentials/{credential_id}
ArchiveCredential  POST   /v1/vaults/{vault_id}/credentials/{credential_id}/archive
```

**Comment 4: headers.** Since this client bypasses the SDK, it must send `anthropic-beta: managed-agents-2026-04-01` itself, along with `anthropic-version` and the API key.